**We start on Azure-hosted Foundry but may move later. Which async tools models can we pick now and still use elsewhere?**

Microsoft Foundry (hosted on Azure) has the shortest model list for async tools, the Messages API feature that lets Claude keep working while a slow tool runs. It has seven entries: Claude Haiku 5.5, Claude Sonnet 5, Claude Sonnet 5.5, Claude Sonnet 5.6, Claude Opus 4.8, Claude Opus 5, and Claude Opus 5.5.

Six of them are also listed on every other platform that offers async tools. The exception is Claude Sonnet 5.6, which Amazon Bedrock's list omits. If the move is to Amazon Bedrock (bedrock-runtime), note that async tools there work through InvokeModel only, not Converse, and aren't available in AWS GovCloud.